**Less thinking, not zero: the equivalent request on Claude Opus 5.6**

Thinking stays on for every Claude Opus 5.6 call, so a developer coming from Claude Sonnet 5.5 can only ask for less of it. The original Messages API request disabled up-front thinking like this:

```json
{"model": "claude-sonnet-5-5", "max_tokens": 4096, "thinking": {"type": "between_tools"}, "messages": [{"role": "user", "content": "..."}]}
```

The rewritten body carries no `thinking` key, has a larger output limit, and turns thinking down through `output_config.effort`:

```json
{"model": "claude-opus-5-6", "max_tokens": 16000, "output_config": {"effort": "low"}, "messages": [{"role": "user", "content": "..."}]}
```